# Timeline: how a Zoom Apps SDK API is typically retired

According to the SDK version migration guide in the Zoom plugin's zoom-apps-sdk skill (GitHub repository anthropics/knowledge-work-plugins), Zoom typically deprecates Zoom Apps SDK APIs gradually, in three stages.

**Stage 1: the documentation changes.** The API is marked deprecated in the docs.

**Stage 2: newer clients report it.** The API's name begins to appear in `unsupportedApis` in newer Zoom clients. That property belongs to the object returned by `zoomSdk.config()`, and it tells an app which of its requested capabilities are unavailable in the current client version. An app that reads it after configuration can degrade gracefully:

```javascript
const config = await zoomSdk.config({
  capabilities: ['authorize', 'getMeetingContext', 'newFeature'],
  version: '0.16'
});

if (config.unsupportedApis.includes('newFeature')) {
  // Graceful degradation
}
```

**Stage 3: the API is gone.** In future client versions it stops working.

**What an app does throughout.** The guide's stated best practice is to check `getSupportedJsApis()` at startup and to implement fallbacks. This check matters apart from deprecation too, because not every API is available in every Zoom client version. The call yields a `supportedApis` list, and the app tests for an API's name before using that API:

```javascript
const { supportedApis } = await zoomSdk.getSupportedJsApis();

if (supportedApis.includes('authorize')) {
  // Safe to use In-Client OAuth
}
```

The two lists look at availability from opposite sides. `supportedApis` is searched to confirm that an API is present, while `unsupportedApis` is searched to learn that a requested capability is absent.